**Q: I'm new to tool use and following Claude Academy's "Claude with Google Cloud's Vertex AI" course. Why would a reminder app need a whole tool just to check the clock?**

Claude doesn't otherwise know when "now" is. The course notes, for Claude in general rather than one model version, that it might know the current date but not the exact time. The "get the current date time" custom tool fixes this by giving Claude both the current date and the exact time. With that starting point, a phrase like "24 hours from now" can be interpreted. It is also the first tool you implement in the reminder project, because it serves as the introduction to how tool calling works.